On Priya's mobile team, everyone opens pull requests as drafts and flips them to ready once the screens are finished. She configured Claude to review pull requests automatically, yet no review starts when her teammates open or push to their drafts.

By default, a Claude Code cloud scheduled task with a GitHub trigger doesn't start a session when a draft pull request is opened or updated. To have the review begin at the moment a draft is marked ready, she changes the trigger's event. At claude.ai/code/routines she clicks the task, opens the menu next to its name, selects **Edit**, and sets the GitHub event to **Ready for review** or **All pull request events**. Then she clicks **Save changes**.

Draft events skipped under the default never show up in the task's **History** list. Cloud scheduled tasks, formerly called routines, are in research preview, so this behavior may change.